**Hosting agent session sandboxes on your own Kubernetes cluster**

A team that wants Claude Managed Agents sessions to use sandboxes on a Kubernetes cluster it operates can self-host them there. The unit of isolation is one gVisor pod for every session, so two sessions do not share a pod. The component in charge of those pods is an open-source project in the kubernetes-sigs GitHub organization, found at kubernetes-sigs/agent-sandbox and called the Agent Sandbox controller.